**We upgraded our advisor from Claude Opus 4.7 to `claude-opus-5-6` and the advice turned into a blob of characters. Did we break something?**

Nothing is broken; the two models return different result variants. In the beta advisor tool of the Messages API, exactly five advisor models return plaintext (`advisor_result`, advice in `text`): Claude Opus 4.8, Claude Opus 4.7, Claude Opus 4.6, Claude Sonnet 5 and Claude Sonnet 4.6. Every other advisor model, `claude-opus-5-6` included, returns `advisor_redacted_result` with the advice in `encrypted_content`.

The executor, meaning the model that asked for guidance, can still read the encrypted advice. Your application can't. The rule follows the model named in the tool's `model` parameter, so check that name against the list of five.